**Claude Code Security Reviewer**

Claude Code Security Reviewer is an AI-powered security review GitHub Action kept in the repository anthropics/claude-code-security-review. It uses Anthropic's Claude Code tool to analyze the code changes in pull requests for security vulnerabilities, and its README describes the analysis as context-aware and deeply semantic. A note at the top of that README recommends using the Claude Security plugin's GitHub Action instead of this action.